# Troubleshooting an earnings search: mistakes and fixes from the earnings-analysis skill

The workflow for the earnings-analysis skill, in the earnings-reviewer plugin of Anthropic's anthropics/financial-services repository, lists common ways that a search for the latest earnings goes wrong and gives Claude a correct approach to follow instead.

**Figures came from training data and no search was run.** The workflow treats training data as outdated. Claude is told to check today's date first and then search explicitly for "latest" or "most recent" earnings.

**A quarter such as "Q3 2024" was assumed to be the latest.** Expectations are not a basis for choosing the quarter. A search can test the assumption: the workflow's example "Tesla Q3 2024 earnings" returns results confirming that Q3 2024 exists.

**The first release found was taken without a date check.** The fix is to read the actual release date on the materials.

**The release date was never compared with today's date.** Claude is to calculate whether the release falls within the last 3 months.

**Work went ahead on a release that is 4+ months old.** Anything older than 3 months counts as the wrong quarter and calls for a new search. When unsure, the advice is to search again with different terms.

**An SEC filing search by company name is unreliable.** A company's filing name may differ from the name people commonly use, as "Meta Platforms, Inc." differs from "Facebook." Searching by ticker symbol finds filings reliably. The document to look for is the most recent 10-Q, the quarterly filing, or the annual 10-K when the quarter in question is Q4.